Seventeen tools, sorted by name prefix into contacts (2 tools), drive (3 tools), meetings (10 tools), and workspace (2 tools), make up the tool set of one meeting-notes connector in the Claude marketplace. That connector is Meeting.ai, which links Claude with a user's Meeting.ai account for recording, reading, and sharing meeting notes. More than half of the 17 carry the meetings prefix.